Samuel builds internal tooling at a logistics firm and is bundling several scripts into a Claude Code plugin. He wants samples of shortcuts that chain scripts together, check what the user typed, or deploy from a configuration.

The example file plugin-commands.md, part of the plugin-dev command-development skill, holds 10 plugin-specific slash command examples. They cover:

- Simple plugin commands with scripts
- Multi-script workflows
- Template-based generation
- Configuration-driven deployment
- Agent and skill integration
- Multi-component workflows
- Validated input commands
- Environment-aware commands

For Samuel's three needs, the closest matches are multi-script workflows, validated input commands and configuration-driven deployment. The skill keeps its general-purpose samples, such as code review and testing commands, in a separate file, simple-commands.md, so plugin-commands.md is the one aimed at plugin authors like him.